**Q: I'm sending several messages into one Claude Agent SDK session, and sometimes two of them get answered together. How do I get one reply per message?**

Hold each message until the previous response's result message has arrived. The result message is what ends each of Claude's responses, so sending after it means Claude answers the new message in a response of its own.

How you wait during streaming input, the mode that keeps a session open for several messages, depends on the SDK language. In TypeScript, your prompt generator awaits a promise, and your `for await` loop over `query()` resolves that promise when the result message comes through. In Python, let the `receive_response()` loop end, then call `client.query()` with the next message.